**Questions and answers about the Claude 4 Invite Contest**

*What was it?*
It was a referral drawing in which existing Claude users earned entries, each one a chance at four months of the Max plan, by inviting people to try Claude 4.

*My Claude access was through a company Enterprise plan. Could I enter with it?*
No. Enterprise, Team and API (Console) users were not eligible. The contest accepted only Free, Pro and Max plan users, and they had to be at least 18 years old.

*Was it open worldwide?*
It was not. In Europe, the eligible countries were Austria, France, Germany, Ireland, Latvia, Serbia, Switzerland and the United Kingdom. Argentina, Barbados, Bermuda, Japan, New Zealand, South Africa and South Korea were also included. The United States was covered except for Florida, New York and Rhode Island.

*A friend created an account from my link. Was that enough for an entry?*
Only if the friend was a unique new user and went on to send Claude at least one message. A sign-up with no message added nothing to the count.

*Did I have to start over each day?*
No. Entries accumulated through the entire 10-day contest, and each successful referral improved the chance of winning.

*Was there a limit?*
Yes, the maximum was 100 entries.

*How would I have learned that I won?*
Anthropic emailed winners after the contest period ended and explained how to claim the reward. A winner then had to send back the requested information within 72 hours.